**Using `/code-review`**

`/code-review` is Claude Code's local code review, and it serves two everyday purposes. Run it as you work to get fast feedback on your changes, usually within seconds to a few minutes. Or pass it a PR number to review a teammate's pull request before you approve it. It runs in your session and counts toward normal usage, unlike the cloud-based `/code-review ultra`.